A startup founder reads an assessment of a rival's copied logo, sees most factors leaning his way, and expects a demand letter attached at the end. None is there, by design. The infringement-triage skill in the ip-legal plugin of Anthropic's claude-for-legal repository tells Claude not to draft the letter automatically, and gives the reason: "The decision to assert is the approver's, not the triage's."

The skill does not draft the cease-and-desist, the takedown or the complaint. Two separate skills cover enforcement drafting, `/ip-legal:cease-desist` and `/ip-legal:takedown`, and both are gated by the approval chain in the practice profile, the plugin's record of the team's enforcement posture and approval matrix. When the triage points toward an assertion and that posture supports it, Claude offers the relevant skill. For the founder's logo dispute, the letter would come through `/ip-legal:cease-desist` and need the approver's sign-off.